The highest payoff among the four ways of modernizing a COBOL system (rehost, refactor, rewrite, replace) has historically come with the greatest cost and the greatest risk. The same path is also where AI shifts the economics more than anywhere else, according to Anthropic's article "COBOL Modernization with AI: Breaking the Cost Barrier." That path is the rewrite, in which the COBOL is converted into a modern language such as Java or Python.